Two people at a knitting-pattern assistant company need different access to the Claude storage bucket. One reads cases and their earlier versions, and the other writes replies. A developer starts editing the stack to add them.

Nothing in the Enterprise Frontier Safeguards (EFS) Amazon S3 stack on Claude Platform needs to change. The grants go in the users' own IAM policies:

- **Reading:** `s3:GetObject` under `transcripts/` and the review folders, `s3:ListBucket` limited to those folders by an `s3:prefix` condition, and `kms:Decrypt` on the key.
- **Earlier versions:** also `s3:GetObjectVersion` and `s3:ListBucketVersions`, with the same limits.
- **Writing responses:** also `s3:PutObject` on `review-responses/*`, with `kms:GenerateDataKey` and `kms:Decrypt` on the key.

Neither user gets an S3 grant on other folders, because the same key encrypts the retained data. Responses use the bucket's default encryption; Anthropic cannot read one written under another KMS key.